**Making a comment on a Claude deck or design double as a request**

Some feedback on a Claude Slides deck or a Claude Design design is something you want Claude to receive as a request, in addition to being posted as a comment. You decide this while writing the comment, provided your access is more than view-only, since view-only users can't add comments at all. The control sits ahead of the send button, and it is a checkbox labeled "Send to Claude."